A florist is preparing slides for a talk at a local garden club and wants them to look gentle and refined, without loud or saturated colors. One option that matches this wish is Desert Rose, a theme in the theme-factory skill of Anthropic's GitHub repository anthropics/skills. Skills, as the repository's README explains, are folders of instructions, scripts and resources that Claude loads dynamically to improve its performance on specialized tasks.

The theme is defined in the file `skills/theme-factory/themes/desert-rose.md`, which describes it as "A soft and sophisticated theme with dusty, muted tones perfect for elegant presentations." That description fits the florist's goal of quiet color and an elegant look. To see what the theme involves, she can open that file in the repository, where the colors, fonts and suggested uses are written out.